**I was going to paste full URLs with ports into `allowed_hosts` for my vault credential. That works, doesn't it?**

It doesn't. On the Anthropic Terraform provider's `anthropic_beta_vault_credential` resource, `allowed_hosts` in `auth.environment_variable.networking.limited` rejects URLs, ports, paths and IPv6 addresses. The list names the destination hosts of outbound requests that the credential's secret is substituted into, and it can hold up to 16 entries. Each entry must be a bare hostname, an IPv4 address or a `*.` wildcard:

```terraform
networking = {
  limited = {
    allowed_hosts = ["api.example.com", "192.0.2.1", "*.example.com"]
  }
}
```